The operations lead at an online furniture shop notices two complaints about its Claude-based support assistant: customers wait too long for replies, and the bill keeps growing. Looking at the code, she finds that every question is sent together with the complete product and returns handbook.

Prompt size explains both symptoms, because larger prompts to Claude cost more money and take longer to process. Retrieval Augmented Generation (RAG) shrinks them. The handbook is divided in advance into smaller pieces, or chunks, and a search step selects only those relevant to the customer's question. A query about returning a sofa travels with the returns chunks alone. Smaller prompts mean faster processing and lower costs, which matters most across many queries. In exchange, her team has to build the chunking and the search.